**Q: I've built a few Zoom integrations, and I'm curious about the method. When Claude uses the Zoom plugin's product-planning skill, what is it told to do before it names an SDK or API?**

The plan-zoom-product skill, part of the partner-built Zoom plugin in the anthropics/knowledge-work-plugins repository, opens its workflow with two steps. Claude is first told to identify the user's actual goal. Next, it is told to classify the problem as one of seven kinds:

- automation
- embedded meetings
- custom video
- in-client app behavior
- event delivery
- AI tooling
- support/phone/contact-center work

Recommending a Zoom surface, the product or interface to build on, such as the Video SDK or Webhooks, is a later step that follows the goal and the classification.